Stopping a FastAPI service that triggers self-hosted Claude Managed Agents workers (beta) from webhooks follows a fixed sequence under uvicorn. SIGTERM arrives, uvicorn lets open requests finish, and then the code following `yield` in the lifespan runs. That last stage is where the Python handler awaits `shutdown()`, shown below, so that in-flight items (the tasks in `inflight`) can upload changed memory files. Since the example handler keeps a request open while its work runs, cap the middle stage with uvicorn's `--timeout-graceful-shutdown`.

```python
async def shutdown() -> None:
    for task in inflight:
        task.cancel()
    await asyncio.gather(*inflight, return_exceptions=True)
```